**Q: Which tools does the Saily plugin expose, and how many are there?**

The Saily MCP (Model Context Protocol) server, listed as a plugin in the Claude marketplace, provides six tools. A tool here is a named operation that an AI agent can call:

- `browse_plans`
- `complete_order`
- `create_checkout`
- `get_payment_providers`
- `get_payment_status`
- `purchase`

Saily is an eSIM store with mobile data plans for travel across 190+ countries. Its server lets agents search plans, create checkout sessions and complete purchases using Shared Payment Tokens (SPT) via Stripe's agentic commerce infrastructure. Two of the six names begin with `get_payment_`, namely `get_payment_providers` and `get_payment_status`.